A court administrator doubts that a tool saving each judge a small slice of the day could matter when the real shortage is judges. Utkarsh Saxena, co-founder and CEO of the legal-tech nonprofit Adalat AI, argued that scale changes the answer. In Anthropic's case study on Adalat AI he said: "Even saving 30 minutes a day per judge, multiplied across 4,000+ courtrooms, is equivalent to adding hundreds of judges to the system without hiring a single one." His reasoning is multiplication: half an hour is minor for one judge, but it adds up over more than 4,000 courtrooms. The claim concerns India, which the case study says has roughly 20 judges per million people, compared with 150–200 in developed countries.